When a real estate agent finishes presenting floor plans, the client's window should empty or show something neutral. Noor, who codes the agency's Windows viewer, wants to know the steps for winding a presentation down.

The `ScreenShareManager` example for the Zoom Video SDK, in the Zoom plugin of Anthropic's knowledge-work-plugins repository, handles `ZoomVideoSDKShareStatus_Stop` in three steps once it has found the tracked share. First, if the share is subscribed, it calls `unSubscribeWithView(mainShareWindow_)` on the canvas of the share action, the object representing that share stream. Second, it removes the subscription from tracking with its helper `RemoveSubscription`. Third, it calls `InvalidateRect(mainShareWindow_, NULL, TRUE)` to clear the share window or show a placeholder. `mainShareWindow_` is the window's `HWND`.

```cpp
auto* sub = FindSubscription(action);
if (!sub) return;

IZoomVideoSDKCanvas* canvas = action->getShareCanvas();
if (canvas && sub->isSubscribed) {
    canvas->unSubscribeWithView(mainShareWindow_);
}

RemoveSubscription(action);

// Clear the share window or show placeholder
InvalidateRect(mainShareWindow_, NULL, TRUE);
```